**Running one tenant's session apart from the others (Python Claude Agent SDK)**

To give a tenant in a shared container its own working and config directories, with no filesystem settings and no auto memory loaded, put all four choices in `ClaudeAgentOptions` and hand it to `query()`. Construct both directories so that other tenants can't read them. The TypeScript form uses `options: { cwd, settingSources: [], env }` and begins `env` with `...process.env`.

```python
from claude_agent_sdk import query, ClaudeAgentOptions
import asyncio

prompt: str = ...
tenant_dir: str = ...
config_dir: str = ...


async def main():
    async for message in query(
        prompt=prompt,
        options=ClaudeAgentOptions(
            cwd=tenant_dir,
            setting_sources=[],
            env={
                "CLAUDE_CONFIG_DIR": config_dir,
                "CLAUDE_CODE_DISABLE_AUTO_MEMORY": "1",
            },
        ),
    ):
        ...


asyncio.run(main())
```